**Q: If one Claude model reasons through the first half of a conversation and I hand the rest to another model, the new one inherits that reasoning, right?**

Don't count on it. For many pairs of Claude models, switching partway through a conversation drops the thinking that the earlier model produced, so the second model continues without it. This holds for many pairs rather than all of them, so check your specific pair before relying on a handoff. A mid-conversation switch also starts the prompt cache over. Both effects point the same way: choose the model once per conversation and keep it for the whole length. When some turns need more work than others, change effort within the conversation instead.